**How to Adapt the Example Text on Unanticipated Problems**

These steps apply to Sections 8.4.2 and 8.4.3 of the NIH/FDA protocol template in Anthropic's clinical-trial-protocol skill. The template's example text is a guide to be customized, and angle brackets mark information that the writer must insert.

1. Name the first recipients. In the example, the investigator reports unanticipated problems (UPs) to the reviewing Institutional Review Board (IRB) and to the Data Coordinating Center (DCC)/lead principal investigator (PI).

2. List what the report contains. The example has four items: protocol identifying information (title and number, PI's name, IRB project number); a detailed description of the event, incident, experience or outcome; an explanation of the basis for deciding that it is a UP; and any protocol changes or other corrective actions taken or proposed.

3. Set the two investigator deadlines. One covers UPs that are serious adverse events (SAEs), and the other covers any other UP. Both kinds go to the IRB and the DCC/study sponsor, and both periods start when the investigator becomes aware. The template supplies no number, only this placeholder: `<insert timeline in accordance with policy>`.

4. Set the deadline for onward reporting. All UPs should also reach appropriate institutional officials (as the institution's written reporting procedures require), the supporting agency head or designee, and the Office for Human Research Protections (OHRP). The same placeholder appears here, but the period runs from the IRB's receipt of the investigator's report.

5. Address participants. Section 8.4.3 asks how participants will be told about UPs, on an individual or aggregate level. If it does not apply to the trial, mark it as not applicable.

The skill's README warns that generated protocols are preliminary and do not constitute official FDA or IRB determination or approval.